**Dynamic workflows in Claude Managed Agents: exact config?**

Set the agent's `multiagent` field to this:

```json
{"type": "multiagent_20261001", "workflows": {"type": "enabled"}}
```

That lets the agent write a workflow, a program that runs many agents in phases, which the server executes in the background. Workflows already default to enabled on the `multiagent_20261001` type, but it's best to write the member out explicitly.

The type needs the `managed-agents-2026-04-01` beta header, which the SDK sets automatically on `client.beta.agents.*` and `client.beta.sessions.*` calls. Amazon Bedrock takes only the `coordinator` type, which can't start runs. Pair the setting with a `system` prompt line saying when to start a run, plus a session budget. This is separate from Claude Code's own `Workflow` tool.